**New admin here. Can our Claude for Government developers write and run code from within the Claude Desktop app, or do they need the command line?**

They can do it inside the app. The **Code in Claude Desktop** setting, under **Product availability** on the admin portal's **Config** page, lets members use Claude Code inside Claude Desktop to write and run code. It is on by default.

If you turn it off, members cannot continue their existing Code sessions. The command-line tool has its own setting, named **Claude Code**, and that one is off by default.